**Q: Which npm packages for a remote MCP server in TypeScript?**

For the TypeScript scaffold in the `build-mcp-server` skill (part of the mcp-server-dev plugin in anthropics/claude-plugins-official), three commands set up the project:

```bash
npm init -y
npm install @modelcontextprotocol/sdk zod express
npm install -D typescript @types/express @types/node tsx
```

There are three runtime dependencies. `@modelcontextprotocol/sdk` is the MCP TypeScript SDK, `zod` defines the tools' input fields, and `express` serves the HTTP endpoint. The development dependencies, installed with `-D`, are `typescript`, `@types/express`, `@types/node` and `tsx`. The server code for this remote streamable-HTTP scaffold goes in `src/server.ts`.